One identifier is not enough to remove a set of tools from a place in Slack. In the Claude Tag API (beta, Claude Enterprise organizations only), the request names both the set of access, called a Bundle, and the specific attachment being removed, called a Bundle target. The first has a `capp_...` ID and the second a `btgt_...` ID. Seeing where the Bundle is attached serves two purposes before a detach: it yields the `btgt_` value, and it shows whether another attachment, such as one on the channel's workspace, would leave Claude's access intact.